Monday's task for a developer at a campsite-booking site has two parts: add a new workspace, then tweak the agent that answers camper questions. He runs Terraform from his laptop and wants to know how to sign in.

One sign-in mode won't cover both. On the Claude API, a login used with the Anthropic Terraform provider manages Claude Managed Agents resources with its default OAuth scopes. Organization resources, such as workspaces and their members, need a login made with `--scope org:admin`.

That flag replaces the default scopes instead of adding to them, so the administrator login loses what the agent change relies on. He uses `--scope org:admin` for the workspace and a default-scope login for the agent. A login whose only scope is `org:admin` acts in no workspace, and a provider block that uses it can't set `workspace_id`.